**Q: I'm an analyst at a finance firm with maybe fifteen minutes to spare. I don't know which Claude model to pick, and I'd like to see something relevant to my industry. Any short tutorials?**

Two Claude Academy tutorials match, and together they take 11 minutes. For the model question, there is "Choosing a Claude model for knowledge workers," a 7-minute tutorial. For your industry, there is "Claude for financial services overview," which runs 4 minutes.

Take the first for the decision about which model to use and the second for an overview of Claude in financial services. Both fit inside your fifteen minutes.